A crossword-hint service estimates each conversation's size with a home-made counter that adds up everything stored in its history, Claude's earlier reasoning included. The model is Claude Haiku 4.5 on the Claude API, and the estimates keep overshooting once a solver has asked a few questions.

The counter measures the conversation as sent, which isn't the conversation as processed. Claude Haiku 4.5 keeps thinking blocks, the reasoning parts of its replies, only for the turn in progress. After the solver types a new message, the blocks inside earlier assistant messages are left out, and the API handles the request as though they never existed. Stripped blocks take no room in the context window and aren't billed.

Sending them back is fine, and the service needn't delete any. Token counting measures a conversation before it's sent. One cost remains: the prompt cache misses from the first stripped block.